**A vague ticket about a frozen spreadsheet**

Priya works the help desk at a logistics firm. A ticket arrives that says only, "It broke while Claude was working." She could start scrolling through system logs, but she has nothing to search for.

The user was working with Claude for M365, which runs inside Office apps such as Excel, PowerPoint, Word, and Outlook. An investigation of a crash or hang starts with the user's own report. Priya asks three questions:

1. What time did the problem happen?
2. Which Office app was it?
3. Did Office close, or did it stop responding?

The time matters most, because it is the key to every other record. Windows, Office, and Claude each keep a record of what happened, and Priya uses the time to find the matching entries. The Windows and Office records exist on Windows only.